**Audit trail of the oncall-kit weather routine**

The weather routine in the fictional weather-week example of Anthropic's anthropics/oncall-kit is a status reporter that makes six posts in a week with a live incident and leaves a record of its choices. Each skip is logged with its reason. Each judgment leaves a flag in the stored report: the hold on an improving mood, the data-gap floor when metrics are missing, and the backlog discount for numbers left over from an earlier spike. The Wednesday 09:40 post fires off the backlog flag.